A backend engineer at a freight company added a shipment-tracking tool to his team's MCP server and removed an old rate-lookup tool. The server is listed as a connector in the Claude directory. A day after deploying, he opens the public listing and still sees the old tool named there, with no mention of the new one.

Two separate steps are involved. Adding, changing, or removing tools on a listed MCP server is done by deploying the change to the server, with no resubmission to Anthropic, and he has finished that part. The tool names shown on the directory listing are part of the listing details, which are maintained separately. To bring them up to date he makes a listing edit in the developer portal at claude.ai/directory/manage, and a reviewer approves that edit.